Porting a loop between languages can silently shorten its output. A TypeScript loop over a Claude Managed Agents (beta) list result keeps fetching pages until `next_page` runs out, and Python behaves the same way:

```typescript
for await (const vault of client.beta.vaults.list()) {
  console.log(vault);
}
```

Translate it to Go with the plain result of `client.Beta.Vaults.List`, and only one page is visited. The Go SDK, like every Anthropic SDK other than Python and TypeScript, reaches all pages through a separate method that returns its auto-paginating iterator.